**Running a command in the course's MCP chatbot**

Besides chatting with a set of documents, users can execute commands in the CLI chatbot that Claude Academy's "Claude with Amazon Bedrock" course builds with the Model Context Protocol (MCP). A leading slash marks a command, while a leading `@` marks a document mention. Command execution therefore takes the form shown here, with the command's own name in place of `command_name`:

```
/command_name
```